`AnthropicAWS` is the SDK client for Claude Platform on AWS. Its setup involves several elements: SigV4 authentication, a credential precedence order that decides which credentials are used first, short-term API keys, a `workspace_id`, and region requirements. The client is documented for each SDK language, alongside these configuration topics.